**Decision guide: window gap or duplicate key?**

These questions follow the rules that the Claude for Manufacturing plugin's data-consolidate skill gives Claude for joining plant exports and classifying the mismatches.

**Do the coverage windows overlap meaningfully?** This check comes first, and it is made by comparing each data source's date coverage before joining. If the windows do not overlap meaningfully, the data sources are not joined at all, per the plugin's shared `absent-is-not-zero.md` rule.

**Is the record dated outside the intersection of the windows?** An activity record in that position is a date-window mismatch (Class 7) and is not assigned to any other class. If it is an open commitment or reference history, its date alone never makes it Class 7, because those records are windowed differently; `join-keys.md` covers them under *Date windows by entity*.

**Does a key repeat?** Test it at the tab's grain, meaning the level at which the contract says rows are unique. For `production_output`, that is production work order, shift and production day. A work order seen on two shifts gives two legitimate rows and is not a duplicate.

**Do rows collide at that grain?** Then it is a duplicate key (Class 8). The cause is a genuine duplicate needing deletion, a correction that was appended instead of replacing the original, or two systems sharing a number space for different things.

**Did a class fire?** It receives its own block in the data quality report, with the plain-language class name in place of the number, the records affected and how many would join after the fix, two or three real rows before and after, the proposed correction or an explicit statement that no automatic fix exists, and one line on what it means for the plant.